**Q: I don't want Claude touching one of my connectors in this conversation, but I'd hate to delete it. Is there an off switch? And will it come back by itself next time?**

There is a toggle for each connector inside the conversation. Click the **+** button in Claude's chat interface, look for the connector under **Connectors** or **Plugins**, and switch it off. The same toggle turns it on again. It won't necessarily come back by itself: outside a project, turning a connector off also turns it off in your new chats until you turn it back on. If a connector seems unavailable in a fresh chat outside a project, check that toggle in the **+** menu.